**Decision guide: does a Zoom Phone user endpoint have an unsuffixed scope?**

Granular OAuth scopes for Zoom Phone user endpoints come in up to three forms: unsuffixed (such as `phone:read:user_setting`), ending in `:admin`, and ending in `:master`. According to the granular scopes reference in the Zoom plugin from Anthropic's knowledge-work-plugins repository, the Users table does not offer all three for every endpoint. The questions below sort them.

**Is the call listing phone users?** Choose `phone:read:list_users:admin` or `phone:read:list_users:master`. The reference shows no unsuffixed version of this scope.

**Is it a batch operation?** The `batch_users` scopes carry `:admin` or `:master` only. Batch adding users takes `phone:write:batch_users`, while updating multiple users' properties in batch takes `phone:update:batch_users`.

**Does it touch user policy?** Getting user policy details uses `phone:read:user_policy` and updating user policy uses `phone:update:user_policy`. Neither is listed without an `:admin` or `:master` ending.

**If every answer was no,** the endpoint belongs to one of five areas: a user's profile, profile settings, calling plan, shared access setting or customized outbound caller ID numbers. Endpoints in these areas list an unsuffixed scope alongside the `:admin` and `:master` versions. Profile settings are a typical case. Getting them is covered by `phone:read:user_setting` and updating them by `phone:update:user_setting`, so the read operation has these three options:

```
phone:read:user_setting
phone:read:user_setting:admin
phone:read:user_setting:master
```